**Building a plugin for a role that has none**

Some roles and workflows are not yet served by any plugin in anthropics/knowledge-work-plugins, Anthropic's collection for Claude Cowork and Claude Code. A team in that position can create its own by reproducing the standard layout:

```
plugin-name/
├── .claude-plugin/plugin.json   # Manifest
├── .mcp.json                    # Tool connections
├── commands/                    # Slash commands you invoke explicitly
└── skills/                      # Domain knowledge Claude draws on automatically
```

All of these components are markdown and JSON files. As an alternative to laying them out by hand, the team can use the plugin Anthropic provides for this purpose, `cowork-plugin-management`.